**Do I really have to hand-write the loop that runs tools and feeds results back to Claude?**

Usually not. For most tool use implementations on the Claude API, the recommended choice is the tool runner. It automatically handles three jobs: tool execution, result formatting, and conversation management.

Without it, those jobs fall to your code. A Messages API response with `stop_reason: "tool_use"` signals that Claude is calling a tool you must run. A hand-written handler has to find each `tool_use` block in the content, run the named tool with the block's input, format the output as a `tool_result` block, and send the conversation back for Claude's next response. Start with the tool runner unless your application needs to manage those steps itself.